The owner of a small fabrication shop spends her week pricing custom jobs, chasing quality paperwork, fielding calls about broken machines and pulling together figures for the morning meeting. She wants help with all of it, and she wants to know who will fix the tool if it misbehaves.

Claude for Manufacturing, a plugin in Anthropic's GitHub repository anthropics/claude-plugins-official, covers that work. Its skills handle quoting make-to-order jobs, writing nonconformances and 8Ds, diagnosing breakdowns and reporting the morning numbers. She installs it from the Claude plugin directory, says "set us up", and then describes what she needs.

On support, the plugin's README is direct. It calls the project a reference implementation that is not actively maintained or monitored and is not accepting contributions. Issues and pull requests may not receive a response, and the project is provided AS IS, without warranty.